**When a shell command outlasts a subagent's turn**

In Claude Code, a Bash or PowerShell command running in the background may still be going after the turn of the subagent that launched it is over. Once the command finishes, the subagent hears about it through a notification from Claude Code. This ability belongs to background subagents, the kind that work concurrently with the main conversation.